Hana is building an internal dashboard for a veterinary clinic chain. She fetched the whole set of AI assistants her team created on AWS, expecting to show each one's instructions and abilities, but those details are missing from every row.

This is how lists work in the beta Claude Managed Agents API for Amazon Bedrock. `GET /anthropic/v1/agents` returns `BetaManagedAgentsBedrockAgentListItem` objects, which carry only a limited set of fields. Other fields, such as `system`, `tools` and `metadata`, are not part of a list item.

To fill in her dashboard, Hana retrieves each agent by its `id`:

```
GET /anthropic/v1/agents/{agent_id}
```

When she wants a version of an agent that is not the current one, she adds `version` to the retrieval.